An export covering three publishing imprints goes into one check, and two-thirds of the rows fail. The developer, who maintains a manuscript-summarizing tool on Claude, had treated the imprints' access records as one shared history because they sit under one parent company as child organizations.

No shared history exists. In the Access Transparency transparency log (beta, for eligible customers, read through the Compliance API), each child organization has its own log and its own origin, the fixed string that identifies a log:

```
axt.anthropic.com/<your organization UUID>
```

A parent organization verifies enrolled children one at a time, even though one parent-organization key reads them all by passing `organization_id`. With Anthropic's open-source verifier, `axt-verify events FILE` fails any event whose `organization_uuid` differs from the UUID passed with `--org`. She should split the export by organization and verify each imprint's part with its own `--org`.